# How to get an imported claude.ai project working in Claude Desktop on 3P

These steps apply after the import wizard in Claude Desktop on third-party (3P) has copied your claude.ai history.

1. **Find what arrived.** Look in the sidebar for chats and on the **Projects** page for projects.
2. **Open the project's page.** Check under the project's card for a **Folders and tasks** link. When the link is there, click it, because the card itself leads to the project's chat. When it isn't, click the card.
3. **Get oriented.** The page lists the project's tasks and chats, and shows rows named **Instructions**, **Memory**, **Scheduled**, and **Folder**. Version 20.3155.0 or later also has a **Files** row for adding files to the project. On a version before 19.9903.0, you see **Context** and **Memory** headings in place of rows; folders sit under **Context**, and its **+** does the job of **Add** next to **Folder**.
4. **Accept the custom instructions.** If the project had any on claude.ai, they wait on this page and don't apply until you review and accept them.
5. **Add the folder again.** The import puts a folder on the project, but in Chat, Claude can't read it until you add it yourself. Click **Add** next to **Folder**, and select **Choose a folder** if the menu shows it. Note the path under the dimmed folder in **Recent**, select **Choose a different folder**, and pick the folder at that path. Claude can read its files in a new conversation in the project.
6. **Resume a conversation.** Open an imported chat from the sidebar and send a message. Your configured inference provider answers it, and claude.ai does not.